Keeping one client's files away from work on another client's matter is handled by a single setting in Anthropic's privacy-legal plugin (claude-for-legal repository). In its default state, a skill operating inside one matter does not read from any other matter's folder at all, and the matter-workspace skill presents that as the confidentiality guarantee for which the setting exists. The setting lives in the practice-level CLAUDE.md file, is named `Cross-matter context:`, and defaults to `off`.